**`tenant.*` events in the Claude for Government Compliance API**

`tenant.*` event types, such as `tenant.sso_configured`, `tenant.admin_added`, and `tenant.config_set`, record tenant-level activity in the Claude for Government Compliance API. They are returned only when the request uses a key created in the tenant admin portal, which only tenant administrators can open. A key created in an organization admin portal returns that one organization's events and never these types, no matter who holds the key.